`citations.mjs`, `ingest.mjs` and `engine.mjs` are three modules of the Contract Reasoning server, the local MCP server in Anthropic's experimental Claude for Healthcare plugin. `citations.mjs` implements citation verification, the guarantee behind the quotes in an answer. `ingest.mjs` handles text extraction from the documents and is also the one module where filesystem paths enter the system. `engine.mjs` contains the run machinery.